**HTTP 400 when changing a service account's role**

An HTTP 400 response to a request that changes a service account's workspace role in the Claude API can mean that the target workspace is archived. Archived workspaces produce that status on this call, so the state of the workspace named by `workspace_id` is one thing to check when it appears. The endpoint that behaves this way is Update Service Account Workspace Member.